Junie is JetBrains' first-party coding agent, meaning an agent that JetBrains offers as its own product, and it is powered by Claude. JetBrains launched it in April 2025. In the period after the launch, according to Anthropic's customer case study, JetBrains observed strong demand among developers for an open AI ecosystem.